Henrik's home-repair advisor shrinks long chats by replacing every message with a stored summary. Customers then have to repeat the measurements they gave a minute ago, because the summary was written before those turns.

The instant `compact()` method in the Claude Cookbook recipe "Session memory compaction" (Anthropic Python SDK, `claude-sonnet-4-6`) keeps those turns. It rebuilds the conversation as one user message carrying the summary, called session memory, followed by all messages not yet summarized:

```python
with self._lock:
    unsummarized = self.messages[self.last_summarized_index :]
    summary_message = [{
        "role": "user",
        "content": f"""This session is being continued from a previous conversation. Here is the session memory: {self.session_memory}.Continue from where we left off.""",
    }]
    self.messages = summary_message + unsummarized
    self.last_summarized_index = 1
```

`last_summarized_index` marks where the summary's coverage ends. It resets to 1, so the next slice begins after the summary message at position 0. The whole swap runs under `self._lock`, the `threading.Lock` shared with background updates.